**My agent uses extended thinking on the Claude API, and old reasoning keeps piling up and eating tokens. Do I have to strip it out by hand?**

You don't. Context editing, which manages the conversation context automatically, has a strategy named `clear_thinking_20251015` that clears the thinking blocks accumulated during extended thinking. According to the Claude Cookbook memory tutorial (for Claude Sonnet 4.6, dated May 22, 2025), the strategy requires thinking to be enabled in the same API call, and context management was in beta with a required flag. These are the relevant arguments to `client.beta.messages.create` in the Python SDK:

```python
betas=["context-management-2025-06-27"],
thinking={"type": "enabled", "budget_tokens": 1024},
context_management={"edits": [
    {"type": "clear_thinking_20251015",
     "keep": {"type": "thinking_turns", "value": 1}}
]},
```

The `keep` value shown retains only the last turn's thinking.